**A routing save is logged even when nothing changed**

Saving the single sign-on routing of a verified domain adds an entry to the Claude Compliance API activity feed (`GET /v1/compliance/activities`) whether or not the routing was altered. To separate real changes from saves with no effect, compare the entry's two lists of identity provider connections, `previous_idp_connection_ids` for before and `idp_connection_ids` for after. A save with no effect leaves them identical. The entry has the type `org_domain_sso_routing_updated`, and its object is called `OrgDomainSSORoutingUpdated`.